An `[ERROR] (FeatureEnabled) ... already enabled` response during Claude Platform on AWS setup needs no fix. It means the AWS account already has outbound web identity federation on, an STS capability that the platform depends on and that is enabled a single time for each account. The response comes from this AWS CLI command:

```bash
aws iam enable-outbound-web-identity-federation
```

To confirm the setting and read the account's issuer URL, follow it with:

```bash
aws iam get-outbound-web-identity-federation-info
```